# Worked example: how long a token minted by an Anthropic federation rule lasts

The `anthropic_federation_rules` data source in the Anthropic Terraform provider (public beta) exposes `token_lifetime_seconds` on each rule. This number is the lifetime in seconds of the access tokens minted via that rule, but it is subject to a cap:

```
max(60, min(this value, 2 × remaining assertion validity))
```

Here "this value" is `token_lifetime_seconds`, and the remaining assertion validity is how much longer the assertion stays valid. Suppose a rule has `token_lifetime_seconds` of 3600. The figures below are illustrative.

| Remaining assertion validity | Doubled | `min` with 3600 | Cap after `max` with 60 |
|---|---|---|---|
| 3000 s | 6000 | 3600 | 3600 s |
| 600 s | 1200 | 1200 | 1200 s |
| 20 s | 40 | 40 | 60 s |

In the first row the assertion has enough time left that the configured value stands. In the second, twice the remaining validity is smaller than 3600, so the cap falls to 1200 seconds. In the third, the inner result of 40 is lifted to 60 by the outer `max`.

Two other attributes on the same item describe the rest of the token. What it is granted appears in `oauth_scope`, a single string of OAuth scopes separated by spaces. Who it acts as appears in `target`: tokens minted via a rule whose target `type` is `service_account` act as that service account. The nested `target.service_account` block gives `service_account_id`, the tagged ID of the service account to mint tokens for, and `service_account_name`, its display name at read time, which is ignored on writes.